A real estate firm's agent compares listings by calling search tools hundreds of times. The developer's safeguard is a timer that kills the process, which leaves half-written reports.

Threshold compaction on the Messages API (edit `compact_20260112`, beta header `compact-2026-01-12`) offers a gentler checkpoint. It summarizes older context when input tokens reach a trigger, and with `pause_after_compaction` set to `true` the API stops after generating the summary and returns the `compaction` stop reason. Client code counts these pauses. The count multiplied by the trigger value estimates cumulative usage, and once that reaches the chosen budget the client adds a user message asking Claude to wrap up.

The number is an estimate, and the counter lives in the developer's own code. A pause can also come with the `refusal` stop reason if safeguards block the summary, so looking for the `compaction` block catches every pause.